**I'm new to running our Claude Enterprise MCP tunnel. What order do the upgrade steps go in, and can I edit the config files ahead of time?**

Hold off on edits: no file should change until the new release has passed verification. Upgrading an MCP tunnel to a new release takes five steps, in this order:

1. Verify the release.
2. Rebuild any images that you built yourself.
3. Prepare the new release, for Helm or Docker Compose.
4. Apply the change.
5. Test the tunnel with a tool call.

Repeat the sequence for each install of the tunnel stack. If yours is a research preview tunnel in claude.ai, read the guidance on upgrading from research preview before starting.